**Do very long-context requests to the Claude API count against a different rate limit from short ones?**

They did once, but that ended on March 13, 2026. Anthropic removed the dedicated rate limits for the 1M token context window on that date, for all models that supported the window. Afterward, your standard account limits applied across every context length. A 20k-token prompt and an 800k-token prompt therefore fell under the same account limits. If your client throttles long-context calls with a separate counter built around the old dedicated 1M limits, switch it to your standard account limits.